`BetaToolRunnerStreaming` is the Anthropic Go SDK's tool runner for streaming responses from Claude. You create it with `client.Beta.Messages.NewToolRunnerStreaming`, passing `tools` (a `[]anthropic.BetaTool`) and `anthropic.BetaToolRunnerParams`. `AllStreaming` yields event iterators, so it is consumed with two nested loops, and two type switches reach the text.

```go
runner := client.Beta.Messages.NewToolRunnerStreaming(tools, anthropic.BetaToolRunnerParams{
	BetaMessageNewParams: anthropic.BetaMessageNewParams{
		Model:     anthropic.ModelClaudeSonnet5_6,
		MaxTokens: 1024,
		Messages: []anthropic.BetaMessageParam{
			anthropic.NewBetaUserMessage(anthropic.NewBetaTextBlock("What's the weather in Tokyo?")),
		},
	},
})

for eventsIterator := range runner.AllStreaming(ctx) {
	for event, err := range eventsIterator {
		if err != nil {
			log.Fatal(err)
		}
		switch e := event.AsAny().(type) {
		case anthropic.BetaRawContentBlockDeltaEvent:
			switch delta := e.Delta.AsAny().(type) {
			case anthropic.BetaTextDelta:
				fmt.Print(delta.Text)
			}
		}
	}
}
```